**Q: Why does Anthropic make me add a string like `user-profiles-billing-2026-10-01` to a request? Is it some kind of credential?**

It's a beta header value. On the Claude API, beta headers let you use experimental features and new model capabilities before they become part of the standard API.

This particular one is the required beta header for Linked billing, the Claude Platform OAuth feature that lets your customers pay for the Claude usage in your product through their own Claude organization. Only requests that send the `billing_policy` field need it. The right to bill a linked customer comes from elsewhere: requests have to be sent as your app's operator service account, a non-human account in your Claude organization. During the beta, endpoints, parameters, and behavior can change.